**Q: Time to rotate our CMEK key. I assume I create a new key configuration and send its ID to Update Workspace?**

No, that approach won't work. In the Claude API's beta organization API, the `external_key_id` parameter of Update Workspace (`POST /v1/organizations/workspaces/{workspace_id}`) is write-once. Once a customer-managed encryption key (CMEK) is attached to a Workspace, it can't be detached or swapped for another one, so sending a different ID is not a rotation path.

Rotate the key material where the key lives: rotate the underlying key on your cloud KMS (key management service). The Workspace's `external_key_id` stays the same through the rotation and keeps referring to the same key configuration.